Concurrent orchestration, also presented as the parallel workflow pattern, is described in Anthropic's "Building Effective AI Agents" guide as running multiple agents at the same time on the same task. Each agent contributes an independent analysis from its own perspective or specialization. The guide likens the pattern to the fan-out/fan-in design pattern from cloud computing. As in that cloud pattern, the agents' results are often aggregated, but aggregation is not required.